# Questions about deletion after Move to project

**Move to project** (Pro, Max, Ultra, and Team plans with Projects, which is in public beta) copies a claude.ai chat or a Claude Code cloud session into a project as a new thread and archives the original. A thread is one of the worker sessions that the project conversation coordinates.

**Where did my chat go?**
Look under **Archived** in your chats list. You can delete it there, but you can't unarchive it. The new thread carries the chat's messages and files.

**Will the archived original stay forever?**
Automatic deletion removes it 14 days after the move at the earliest, and the thread remains in the project. There are exceptions, including anything you moved before a 14-day notice first appeared for you in the move dialog.

**Can I prevent that deletion?**
For a chat, you can't. For a cloud session, unarchive the original within 14 days of the move.

**Does deleting the original harm the thread?**
It doesn't. When only the original is deleted, the thread and its files stay in the project.

**What if I delete the thread or the whole project?**
Deleting the project, or choosing **Delete** in the thread's menu, usually removes the archived chat or cloud session as well. Check your archive afterward, and delete the item there if it's still listed.

**Does deleting the thread make the project forget its contents?**
No. Whatever Claude already read from that thread is kept by the project conversation and by the other threads.